**Q: I believe the clinical-trial-protocol skill's FDA template brings up HIPAA when a trial draws on patients' existing charts. Is that so?**

Yes. Section 8.1 of the template in anthropics/healthcare addresses the case where an individual's medical chart, or results of diagnostic tests done as part of regular medical care, will be used for screening or for collecting trial data. In that situation, Health Insurance Portability and Accountability Act (HIPAA) rules should be followed as applicable, along with other relevant federal or state laws and local institutional requirements. The template also asks that Section 8.1 then note which information is to be obtained through review of existing data.